**Questions a product lead might ask about workload authorization grants**

*What does the feature let a customer's agent do?*
An agent running in Claude Managed Agents can get an access token for your MCP server under its own identity. Anthropic delivers a workload authorization grant to your OAuth token endpoint, your authorization server verifies it, and the server replies with an access token.

*What is inside a grant?*
It is a JSON Web Token (JWT) with a short lifetime that names the agent and the organization the agent belongs to. The format is based on the Workload Authorization Grant draft specification, `draft-carleton-workload-authz-grant`.

*Will the same verifier accept Claude Tag?*
No. Claude Tag's tokens use a different format and fail the checks that apply to Claude Managed Agents grants.

*Can we test it today?*
Only after asking. The feature is in beta on the Claude API, under the beta header `managed-agents-2026-04-01`, and access is by request at https://claude.com/form/workload-authorization-grants.

*Is it eligible for zero data retention (ZDR)?*
It is not, with one exception: self-hosted Managed Agents under Legacy ZDR. Sessions are stateful resources, and their transcripts persist until you delete them.

*What must our infrastructure already support?*
Two servers are involved. The MCP server has to implement MCP authorization, use the streamable HTTP transport, and be reachable at a public `https` URL on the default port. The OAuth authorization server has to take JWT bearer token requests as defined in RFC 7523 with no client authentication, and it has to let your team inspect the JWT's header and claims.